An engineer at a veterinary clinic software company has been asked to make the Claude-powered appointment summarizer visible in the company's monitoring tool. She assumes there is a single switch to flip and only wants to know where it is.

Claude Platform actually offers OpenTelemetry tracing in two forms: SDK tracing and API tracing. OpenTelemetry is an open standard for recording traces, which are timed records of the work behind a request. The two forms have their own coverage, so her first step is to choose between them.

The comparison is in the OpenTelemetry overview at `https://platform.claude.com/docs/en/manage-claude/opentelemetry.md`. That page sets SDK tracing coverage beside API tracing coverage, describes the content modes and limits, shows example traces, and states the token counting rules. The example traces let her see what output to expect before she picks one form.